A department head wants to roll out an assistive drafting tool and asks the company's lawyer who has to approve it. The same week, another team proposes a customer-facing AI feature. The two requests seem to deserve different levels of review.

The practice profile template in Anthropic's `ai-governance-legal` plugin, part of the claude-for-legal repository, sorts AI uses into three risk tiers. The approval paths shown are placeholders that the cold-start-interview skill fills in for each company:

- **Standard**: team approval or department head; for example internal productivity tools and assistive drafting.
- **Elevated**: legal / privacy review required; for example customer-facing AI, HR use cases and data-heavy tools.
- **High**: C-suite or board level; for example consequential automated decisions, biometric uses and a new AI product launch.

Going by these examples, the drafting tool is Standard and the customer-facing feature is Elevated.